While reorganizing a repository in a Claude Desktop Code session, Mei noticed that Claude stopped to ask permission each time it wanted to move or rename a file. She works in Accept edits mode and did not remember these questions from the week before.

This came from Claude Desktop v18.57950.2 (2026-12-09), which changed Accept edits mode in Code to ask before running the `mv` command. The exception is an allow rule that approves the command. If Mei wants moves to go ahead without a question, she can add an allow rule such as:

```
Bash(mv *)
```

With a rule like that approving it, Accept edits mode runs `mv` without asking. Without one, she approves each `mv` when Claude asks.